Long replies create a waiting problem for a Claude-powered support agent: if nothing appears until generation ends, a shopper asking for a detailed policy explanation sees no text in the meantime. Showing the reply bit by bit while Claude is still producing it makes the delay seem shorter and can leave users more engaged and more satisfied. This progressive delivery is called streaming, and it suits chatbots whose answers may run long.